**Cutting context usage by 90% or more**

A reduction of 90% or more in context usage is the benefit reported for removing upfront tool definitions from a Claude application and discovering tools on demand. The same change lets the application grow to thousands of tools. It works because only relevant capabilities are returned when needed, so hundreds of definitions no longer have to be front-loaded. The figure comes from the Python recipe "Tool search with embeddings" in the Claude Cookbook, where the replacement is one tool named `tool_search`.